Android-MCP is a lightweight, open-source tool that runs as an MCP server for the Android operating system. MCP servers supply tools that an AI agent can call, and this one acts as a bridge between AI agents and Android devices. It is listed among the plugins in the Claude marketplace, where its page carries an "Add to Claude" option and the tagline "Lightweight MCP Server for Android Operating System."